**SCIM group mappings in Claude Enterprise: name matching**

SCIM group mappings in Claude Enterprise depend on group names matching between the identity provider (IdP) and Claude.ai. With SCIM enabled, the IdP is the source of truth for user accounts. If a group's name in the IdP stops matching what is configured in Claude.ai, the members of that group lose access to the Claude Enterprise organization. The loss lasts until the group mappings are updated. Admins find the Enable group mapping table at Organization settings → Organization and access → User provisioning → SCIM directory sync.